**My understanding is that when Claude does something in an app through ICP MCP, it acts as me, under the identity I have for that app. Correct?**

That matches the Claude marketplace listing for ICP MCP, the integration that connects Claude to Internet Computer (ICP) applications. In the listing's words, "Internet Identity lets Claude act on your behalf using your app-specific identity." Internet Identity is therefore the mechanism, and the identity Claude uses is your own app-specific one. A condition applies on the app's side too: existing Internet Computer apps must explicitly enable agent access. Having your identity available does not remove that requirement, so an existing app has to opt in before Claude can act in it for you.